`claude_code_self_hosted_orchestrator_spawn_hook_failures_total{cause}` breaks down failures of the `spawn-runner` hook, which the Claude Code self-hosted orchestrator invokes to start runners for queued sessions. The `cause` label is `exit_code`, `timeout`, `signal`, `exec_error`, `session_refused`, or `setup_error`, and the series requires Claude Code v2.1.341 or later. A separate series, `claude_code_self_hosted_orchestrator_spawn_hook_duration_seconds`, is a histogram of hook durations. Self-hosted environments are in public beta on Team and Enterprise plans.